**Tag tasks the Admin API doesn't cover**

Creating a project or a tag key is not possible through the Claude Admin API, where project tags are in beta. Several settings are likewise handled in claude.ai. Archiving and restoring keys or their listed values is one, and choosing **Any value** or **Predefined values only** is another. The rest are requiring a key on newly created projects, allowing it on chats and sessions, and requiring it on new chats and sessions. An organization owner manages those settings on the tags page, `https://claude.ai/admin-settings/tags`.